# How to Join a Meeting with the Zoom Meeting SDK on Linux

These steps follow the Linux reference in the partner-built Zoom plugin of anthropics/knowledge-work-plugins. The reference warns that methods and types may vary by SDK version, so check the SDK headers.

**1. Register a callback.** `IMeetingService` is the interface for meeting operations. Call `SetEvent(IMeetingServiceEvent*)` to set the meeting callback. It returns an `SDKError`.

**2. Describe the meeting and the participant.** The `JoinParam4WithoutLogin` struct carries these details:

```cpp
struct JoinParam4WithoutLogin {
    UINT64 meetingNumber;               // Meeting number
    const zchar_t* userName;            // Display name
    const zchar_t* psw;                 // Meeting password
    const zchar_t* vanityID;            // Personal link name
    const zchar_t* customer_key;        // Customer key
    const zchar_t* webinarToken;        // Webinar token
    const zchar_t* userZAK;             // Zoom Access Key
    const zchar_t* app_privilege_token; // App privilege token (for raw data)
    const zchar_t* onBehalfToken;       // On behalf token
    bool isVideoOff;                    // Start with video off
    bool isAudioOff;                    // Start with audio off
};
```

Among the token fields, `app_privilege_token` is the one tied to raw data. `userZAK` holds the Zoom Access Key, and `onBehalfToken` holds the on behalf token.

**3. Enter the meeting.** `Join(JoinParam&)` joins a meeting, while `Start(StartParam&)` starts one. Both report their outcome as an `SDKError`.

**4. Watch the state.** `GetMeetingStatus()` returns a `MeetingStatus`. `MEETING_STATUS_IDLE` means there is no meeting, and `MEETING_STATUS_CONNECTING`, `MEETING_STATUS_WAITINGFORHOST` and `MEETING_STATUS_INMEETING` mean connecting, waiting for the host and in the meeting. The reference also lists `MEETING_STATUS_RECONNECTING`, `MEETING_STATUS_FAILED` and `MEETING_STATUS_ENDED`. For details about the meeting itself, `GetMeetingInfo()` returns an `IMeetingInfo*`.

**5. Exit.** Call `Leave(LeaveMeetingCmd)`, which also returns an `SDKError`.